Attach, enumerate, detach: a Java program can do each of these to the resources of a Managed Agents session that already exists, where resources are attachments like uploaded files. The Anthropic Java SDK gathers the three operations in one beta service as `add`, `list` and `delete`. Attaching uses `ResourceAddParams` and detaching uses `ResourceDeleteParams`, while listing can be called with the session ID alone. That service is reached through `client.beta().sessions().resources()`.

```java
import com.anthropic.models.beta.sessions.resources.ResourceAddParams;    // for add
import com.anthropic.models.beta.sessions.resources.ResourceDeleteParams; // for delete

var listed = client.beta().sessions().resources().list(session.id());
```